**We rebuild `tools` per request from whichever of our four backends passed a health check. Reasoning keeps vanishing on Claude Fable 5.1. Better design?**

Stop rebuilding. Claude Fable 5.1 has preserved thinking, so the Claude API checks each replayed thinking block against the tool set that produced it, and an array that follows health checks keeps failing that match. With a small fixed set like yours, build the complete array before the first request, mark tools that may not be ready with `defer_loading: true`, store the array exactly as sent, and replay it every turn. Keep at least one tool non-deferred from the first request, because deferring all of them can get a 400. If you use the tool search tool, unavailable tools stay out of `tools` until they are available.